**Q: I saw something called Sales Analytics Agent on the Claude marketplace. What is it for?**

Sales Analytics Agent is a plugin listed on the Claude marketplace, and its purpose is to get you ready for a Salesforce pipeline review. According to its listing, it helps with three questions before that meeting: what is open, what changed, and which deal to discuss first. The last of these gives the review a starting point, since the plugin helps you pick the deal that should open the conversation.

The plugin includes a skill named salesforce-ask, which guides the review, and it ships with a Salesforce server as one way to connect. You can also connect with the CLI, try a sample, or use a redacted CSV.